**We configured Claude Tag by hand months ago and I'm now moving it into Terraform. The plan warns about clearing settings but won't say what's there. How do I avoid losing things?**

Import the channel or workspace before you apply. The plan warns that settings will be cleared without listing the stored values, and importing first is how you see them and keep them.

The risk is real on the very first apply. For `anthropic_beta_claude_tag_slack_workspace`, that apply always clears the settings you left out. For `anthropic_beta_claude_tag_slack_channel`, it does so if the channel is already set up. The affected settings are `enabled`, `instructions`, `model`, `environment_id`, and `guest_policy`, and cleared values can't be recovered. The Claude Tag API that the Anthropic provider calls is in beta, for Claude Enterprise organizations only.